**Early literacy lessons with nothing to hand out**

Young students working on phonemic awareness or oral language often hold only response cards, or nothing at all. That describes K-2 lessons on RF.\*.2, RF.\*.3 phonics warm-ups and listening comprehension. Claude is instructed to tell the teacher in two places that no student document exists: the Materials line of the lesson plan and the message that accompanies it. The document that these lessons often lack is `student_materials`, according to the ELA reference of Anthropic's `k12-lesson-plan-creation` skill.